Several people at a game studio create memory stores, and Rafael wants to pick out the ones he made. The Anthropic Terraform provider (public beta) gives him two ways through its `anthropic_beta_bedrock_memory_stores` data source, both named `created_by_me`.

The first is an optional Boolean argument. When true, it returns only memory stores that the caller created. Its default is false, so he has to turn it on.

```hcl
data "anthropic_beta_bedrock_memory_stores" "mine" {
  created_by_me = true
}
```

The second is a read-only Boolean on each entry of `items`, the list of results. It is true when the caller that made the list request created that store and false otherwise. Rafael can leave the argument at false and read this flag to tell his stores from his colleagues'. In both cases "me" means the caller making the request.